**So here's my problem: my agent writes useful notes into a memory document during its sessions, and I also define that document in Terraform. How do I keep an apply from wiping the notes?**

Tell Terraform to ignore the content. Agents modify memory documents while sessions run, and an Anthropic Terraform provider configuration that also manages a document's `content` can overwrite those edits. For each document the agent owns, put this block inside its `anthropic_beta_memory` resource:

```hcl
lifecycle {
  ignore_changes = [content]
}
```

The deciding question is who owns the document's text. Add the block to the `anthropic_beta_memory` resources for documents that belong to agents, such as the notes you describe.